A support lead for a virtual events startup has three tickets about the company's custom Zoom video rooms. One user gets no audio or video feed at all, one sees only herself, and one is rejected on entry. He wants to send engineering a likely cause with each ticket.

The fast decision tree in the Zoom plugin's Video SDK runbook, part of Anthropic's `knowledge-work-plugins` repository, maps each symptom to a cause:

- **No media stream:** check the lifecycle order, since `getMediaStream` must come after `join`.
- **Only local video works:** the event-driven remote attach flow, which attaches other participants' video in response to events, is missing.
- **Join auth errors:** the JWT claims are mismatched or the token has expired.

So the first ticket points at call order, the second at rendering of remote participants, and the third at the JWT, the server-generated token.